A graduate student installed Node.js for a course long ago and can't remember which release it was. Now he wants Claude Desktop to read his thesis folder, and he needs to know whether the laptop is ready.

The piece that provides file access is the Filesystem Server, a local Model Context Protocol (MCP) server that gives Claude Desktop file tools. Like many other MCP servers it requires Node.js to run, and it specifically needs Node.js 24 or later. In a terminal or command prompt, he checks what he has:

```bash
node --version
```

A version below 24 doesn't meet the Filesystem Server's requirement. Node.js is downloaded from nodejs.org, and the LTS (Long Term Support) version is the recommended choice for stability. With version 24 or later in place, he can go on to configure the server.